Matching "started" messages to "finished" messages by arrival order worked for a bike-share repair planner until the agent kicked off a second batch job. In Claude Managed Agents (beta), each dynamic workflow run has an identifier, and both `workflow_run.created` and `workflow_run.status_ended` carry it as `workflow_run_id`. A client pairs the two events through a set of strings that begins empty: add the ID on creation, drop it on ending. At any moment the set contains exactly the runs that have started and not yet ended.

```typescript
const openRuns = new Set<string>();
// inside switch (event.type):
case "workflow_run.created":
  openRuns.add(event.workflow_run_id);
  break;
case "workflow_run.status_ended":
  openRuns.delete(event.workflow_run_id);
  break;
```

The Python equivalent is `open_runs: set[str] = set()` with `add` and `discard`. No endpoint lists runs, so after a reconnect the set is rebuilt by listing the session's events with `types[]` set to those two event types.